**Lasting 404 on AWS and Google Cloud: profile and timing causes**

A lasting 404 on a Safety Cases API message read (a request to read a flagged message) can trace back to how or when you sent the message. On Claude Platform on AWS and Claude Models on Google Cloud (Anthropic managed), the possible causes include sending it:

- with a user profile
- before the workspace started using its safety data bucket
- before message reads became available on your platform